A person on Claude's new memory experience who wants to bring in memories from another AI provider needs two things: the export prompt to give that provider and somewhere to paste its answer. Claude's import flow shows both on opening. On the web or Claude Desktop, reach it through Settings > Your Claude, or Settings > Memory if the account has the older Settings layout, and select "Import".